**My cleanup script crashed partway through disabling a federation rule across several workspaces. If I rerun it, will the ones it already handled throw errors?**

Repeating those calls won't fail on that account. The Claude API's Remove Federation Rule Workspace endpoint is idempotent, meaning a repeated request is safe: `DELETE /v1/organizations/federation_rules/{federation_rule_id}/workspaces/{workspace_id}` succeeds even when the rule's enablement for that workspace has already been removed.

Your script can therefore start again from the top of its workspace list without first checking which removals went through. One consequence is that a successful response doesn't prove the rule was still enabled for that workspace when you called. Each rerun still needs an OAuth access token with the `org:admin` scope, because Admin API keys are not accepted.